A team behind a podcast-hosting app has an agent session migrating their test suite. Partway through, an admin issues a new GitHub token to replace the old one. The developer's plan is to throw the session away and start another with the fresh token.

That isn't needed. In Claude Managed Agents, a mounted GitHub repository is a session resource, and its authorization token can be rotated on the existing session by updating that resource. With the Java SDK, under `client.beta()`, he looks up the resource ID and sends the new token:

```java
var listed = client.beta().sessions().resources().list(session.id());
var repoResourceId = listed.data().get(0).asGitHubRepository().id();

client.beta().sessions().resources().update(repoResourceId, ResourceUpdateParams.builder()
    .sessionId(session.id())
    .authorizationToken("ghp_your_new_github_token")
    .build());
```

The first two lines read the ID of the first listed resource as a GitHub repository. The update then sets `authorizationToken` on that repository's resource within the same session.